# Recipe: Turning a Plain Messages Call into an Agent Skills Call (Python)

**Goal.** Start from an ordinary text request to claude-opus-5-6 on the Claude API and extend it until Claude can build a slide deck with `pptx`, one of Anthropic's pre-built Agent Skills. A Skill is a folder of instructions, scripts, and resources that adds to Claude's capabilities.

**Step 1: Begin with the familiar arguments.** Create the client with `anthropic.Anthropic()`, then prepare `model`, `max_tokens`, and a user message.

**Step 2: Supply somewhere for the Skill to run.** The code execution environment is where Skills do their work, so the code execution tool has to be present in `tools`. Confirm as well that the model is among those in that tool's API support section.

**Step 3: Name the Skill.** Add the `container` parameter with a `skills` array. Give the entry its two mandatory fields, `type` and `skill_id`. A third field, `version`, is optional; this recipe sets it to `latest`, and a specific version in that position would pin the request instead.

**Result.**

```python
client = anthropic.Anthropic()

response = client.messages.create(
    model="claude-opus-5-6",
    max_tokens=4096,
    container={
        "skills": [{"type": "anthropic", "skill_id": "pptx", "version": "latest"}]
    },
    messages=[
        {"role": "user", "content": "Create a presentation about renewable energy"}
    ],
    tools=[{"type": "code_execution_20250825", "name": "code_execution"}],
)
```

**Variations.** To make more Skills available in the same call, append further entries to `skills`, each with its own `type` and `skill_id`. The ceiling is 20 Skills for a single request.

**A slip to avoid.** Steps 2 and 3 belong together. Filling in `container` does not replace the `tools` entry, because Skills require code execution and the tool has to be declared in the request.